**Q: Who gets the final say over which sites an agent reads on self-hosted Claude Managed Agents, the agent's author or the server admin?**

Both set limits, at different levels. An agent has its own web search and web fetch restrictions, which determine what it can read just as on the hosted service. The operator can optionally add server-wide settings that cover every agent: `web_tools.allowed_domains`, `web_tools.blocked_domains` and `web_tools.max_content_tokens`.

When the two disagree, the server refuses to save the agent. An author who lists a domain that the server doesn't allow, for example, can't save that agent. An existing agent that conflicts with the limits should be updated before you start sessions with it. Note also that adding any of the server-wide settings turns web tools on.